After Claude builds a chart with the code execution tool, or a skill produces an output file, your program still needs a local copy. Start with the Messages response from that request and look inside its `bash_code_execution_tool_result` content block, which gives the new file's `file_id`. The Claude Files API serves the content at `GET /v1/files/{file_id}/content`, and Python SDK users reach it through `client.files.download`, saving the result with `write_to_file`:

```python
file_content = client.files.download(file_id)
file_content.write_to_file("downloaded_file.txt")
```

Files that you uploaded yourself can't be retrieved this way.